**Q: Any API for seeing how far our people have gotten in Claude Academy courses?**

There is one among the Claude API's beta Organization endpoints, called List Academy Enrollments:

```
GET /v1/organizations/academy/enrollments
```

It returns the Academy Enrollments belonging to the organization's members. An Academy Enrollment pairs one member with one Claude Academy course and shows that member's progress in it. Each entry therefore describes progress in a single course, so the list is read as member-and-course records rather than as one overall figure per person.